A new hire on a payments team, Tobias, keeps getting stuck on unfamiliar code and wonders what kinds of help he could ask for directly inside the team's GitHub pull requests and issues.

The documentation of Claude Code Action, a GitHub action that runs Claude Code on pull requests (PRs) and issues, names three kinds of work that fit his needs. Claude can answer questions by analyzing the code and explaining it. It can implement code changes on request, which the documentation scopes to simple to moderate changes. It can also perform code reviews, analyzing what a PR changes and giving detailed feedback. Tobias could therefore ask why a function behaves as it does, request a modest fix, or ask for feedback on his own PR before a colleague looks at it.